**I thought the `auto` permission policy in Claude Managed Agents meant my app would never be asked to approve anything. Was I wrong?**

Yes. With `auto` set on the agent toolset, a tool call can still pause and wait for approval. Your application handles this in the loop that reads the session's event stream: when a call is paused, the loop replies `allow` or `deny`.

In Anthropic's Go SDK, the policy is available from version 1.72.0 and is selected with `OfAuto: &anthropic.BetaManagedAgentsAutoPolicyParam{}` in the toolset's `DefaultConfig`, on the beta agent params. If you choose it, include approval handling in your stream loop. For runs that no person is watching, that handling should answer `deny`.